When an organization's package mirror requires authentication, every Claude Science user supplies personal credentials in one of two ways. The file route uses `.claude-science/conda/.netrc` in the home folder, created if missing and made readable only by that user, with this line added:

```
machine MIRROR_HOST login USERNAME password TOKEN
```

The other route is the Claude desktop app. Open **Science** from the sidebar, or **Settings > Capabilities** when it's absent, find **Package mirror**, and select **Add** beside **Your login** to save a username and password or token.